Which contract points are worth fighting over depends partly on who sits across the table, for example a large company or a startup. Because of that, Anthropic's commercial-legal plugin has Claude confirm, before delivering a vendor agreement review, that the type of counterparty was taken into account. The requirement is the counterparty-context item on the pre-delivery quality checklist of the vendor-agreement-review skill in the claude-for-legal repository.